**Do I have to type everything to Claude? My thoughts run faster than my fingers.**

No, you can speak to Claude instead of typing. Speaking is a good fit in two situations. One is yours: you want to get thoughts out of your head as quickly as possible. The other is when you want to process your thinking out loud, as you might with a colleague. The Claude Academy course AI Fluency for Scientists (beta) practices this in its lesson "Try speaking out loud." Speech is messier than typing, so check what Claude did with what you said.